**A teammate says `Pathname(...)` in our Claude upload helper is just style, and a normal string path would do the same job. Can I simplify it?**

No, the two behave differently. In the Anthropic Ruby SDK, a plain `String` given to `client.files.upload` is treated as the contents of the file. The SDK doesn't open it as a path, so passing `"invoice.pdf"` would upload those characters of text instead of the PDF. A file on disk has to be passed as a `Pathname`, for example inside `Anthropic::FilePart`:

```ruby
require "pathname"

file = client.files.upload(
  file: Anthropic::FilePart.new(Pathname("invoice.pdf"), content_type: "application/pdf")
)
```

Keep the helper as it is. This Files API call needs Ruby SDK 1.64.0 or later and no beta header.